Self-hosted Claude Managed Agents 0.18.0, like the releases before it, asks an authorization service that you run yourself only about whole resources. A memory store is one example: the question covers the entire store and never its parts. Rules that deny just a part of a resource need a change before you roll back to such a release. Deny the whole resource first.